**How to track the git commits that Claude Code makes**

Claude Code's OpenTelemetry export can report each successful `git commit` on the `claude_code.tool_result` event, which is logged when a tool finishes running.

**1. Turn on event export with tool details.** The commit attributes appear only with `OTEL_LOG_TOOL_DETAILS=1`.

```bash
export CLAUDE_CODE_ENABLE_TELEMETRY=1
export OTEL_LOGS_EXPORTER=otlp
export OTEL_EXPORTER_OTLP_PROTOCOL=grpc
export OTEL_EXPORTER_OTLP_ENDPOINT=http://localhost:4317
export OTEL_LOG_TOOL_DETAILS=1
claude
```

**2. Read the `vcs` attributes on v2.1.269 or later.** After a successful commit by the Bash or PowerShell tool, the event carries `vcs.ref.head.revision` (the commit SHA), `vcs.ref.head.name` (the branch that received the commit) and `vcs.ref.head.type` (the value `branch`). A commit on a detached HEAD has neither the name nor the type.

**3. For the Bash tool, also parse `tool_parameters`.** This attribute is a JSON string. A successful commit adds `git_commit_id` and `git_branch` to it. Expect two lengths of ID: `git_commit_id` is the full SHA if the commit is the HEAD of the session's working directory, and git's abbreviated SHA in any other case. On a detached HEAD, `git_branch` is left out.

**4. Recover the command.** The Bash tool's parameters include `bash_command`, `full_command`, `timeout`, `description` and `dangerouslyDisableSandbox`.

**5. Allow for a second tool named Bash.** The desktop app's workspace Bash tool also reports `tool_name` as `Bash`, yet its `tool_parameters` contain only `bash_command`, `full_command` and `timeout`. A parser should treat the remaining keys, including `git_commit_id` and `git_branch`, as optional.